**Can I avoid hardcoding the workspace and region in my Claude Platform on AWS code?**

Yes. The Anthropic SDK clients for Claude Platform on AWS read both values from environment variables automatically. `ANTHROPIC_AWS_WORKSPACE_ID` holds the workspace ID, and `AWS_REGION` holds that workspace's AWS region:

```bash
# Replace these values with your workspace ID and its AWS region
export ANTHROPIC_AWS_WORKSPACE_ID='wrkspc_01AbCdEf23GhIj'
export AWS_REGION='us-west-2'
```

A workspace is bound to a single AWS region, so use the region your own workspace belongs to. If you don't have the ID handy, look under **Workspaces** in the Claude Console or on the AWS Console service page.